`expires_at` is the time until which an old key or bucket must be kept for Enterprise Frontier Safeguards (EFS, beta) on Google Cloud's Agent Platform. It is found by retrieving the project's data controls through the beta data controls API on the Claude API, where it is listed in `retired_keys` for a Cloud KMS key or `retired_buckets` for a Cloud Storage bucket. A key or bucket moves into those fields only after EFS stops using it for new data.